**Q: Does signing in to the `ant` CLI through the browser give me access to everything in my Anthropic organization?**

No. The token that an interactive `ant auth login` issues is bound to one organization and at most one workspace, and the Claude API shows that token only the resources belonging to that workspace. Resources in another workspace won't appear.

If you work across several workspaces, create one named profile (a saved login with its own settings and tokens) for each. With a research workspace and a support workspace, for example:

```sh
ant auth login --profile research
ant auth login --profile support
ant --profile research models list
```

Choose the matching workspace in the browser picker during each login. `ant auth status` tells you which workspace is active.